The Claude API's advisor model list holds 19 entries, and it is shared by the Messages API and Managed Agents, each in beta. The advisor is a model that gives strategic guidance to the executor, the model doing the task. Fifteen entries also appear on Claude Platform on AWS: Claude Fable 5.2, 5.1 and 5; Claude Opus 5.6, 5.5, 5, 4.8, 4.7 and 4.6; Claude Sonnet 5.6, 5.5, 5 and 4.6; and Claude Haiku 5.5 and 4.5. The remaining four are Claude Mythos 5.2, Claude Mythos 5.1, Claude Mythos 5 and Claude Mythos Preview.